Your redirect handler is never reached, and the person sees an error page instead. For an app using signing in with Claude (in beta), one cause of this outcome is a standard authorization request in which a parameter is absent or has an invalid value. Check the code that assembles the authorization request and repair the missing or invalid parameter there.